Copying the `{}` pattern from web search or bash is a mistake when you add tool search with the Anthropic Go SDK. Those tools can rely on zero values, while tool search has a string enum for its type and requires an explicit value. For BM25 search, give `ToolSearchToolBm25_20251119Param` the value `anthropic.ToolSearchToolBm25_20251119TypeToolSearchToolBm25_20251119`. For regex search, fill in `ToolSearchToolRegex20251119Param` as shown here.

```go
search := anthropic.ToolSearchToolRegex20251119Param{
    Type: anthropic.ToolSearchToolRegex20251119TypeToolSearchToolRegex20251119,
}
```